# Briefing: Harness Primitives for Long-Running Claude Agents

**What it is.** The GitHub repository anthropics/cwc-long-running-agents carries the title "Harness Primitives for Long-Running Claude Agents". A harness here means the machinery around an agent that keeps its work going and judges when it is done. The repository was built as the take-home for the Long-Running Agents station at Code with Claude 2026.

**Status.** The README states: "These are example ingredients, not a turnkey harness." It also labels the repo an event demo that is not maintained and is not accepting contributions.

**Purpose.** Claude Code's built-in `/goal` command already offers a generator/evaluator loop. The repository ships the same underlying primitives as short, readable hooks and a subagent, which lets a developer inspect how each mechanism works and put together a harness tuned to a particular project. Its README recommends trying both the in-product features and a custom harness to find out which suits one's workflow.

**Lineage.** Two Anthropic engineering posts supply the patterns: "Effective Harnesses for Long-Running Agents" (Nov 2025) and "Harness Design for Long-Running Application Development" (Mar 2026).

**Contents.** Three primitives make up what the README calls the quality loop:

- The Default-FAIL contract sets every criterion to `false` until the agent has opened evidence.
- The fresh-context evaluator is a separate agent that grades work from a context window that never saw the build.
- The agent-maintained handoff has the agent write its own progress notes and commit to git.

Two further operator-control hooks are included for times when a person wants to watch the agent or intervene.